**Finding the model name, directories and session cost for a Claude Code status line**

A short label such as `"Opus"` and a full identifier such as `"claude-opus-5-5"` reach a Claude Code status line script as `display_name` and `id` inside `model`. Directories and git details are in `workspace`: `current_dir`, `project_dir`, `added_dirs`, plus `git_worktree` and `repo` (`host`, `owner`, `name`) when they apply. Estimated spend, which may not match the bill, is `total_cost_usd`; it shares the `cost` object with `total_duration_ms`, `total_api_duration_ms`, `total_lines_added` and `total_lines_removed`. Because the values are nested, scripts reach them with dotted paths.

```bash
input=$(cat)
echo "$input" | jq -r '.model.display_name'
echo "$input" | jq -r '.cost.total_cost_usd'
```